# Design Note: Three Tools for a Reminder Assistant

**Context.** The reminder project in the Claude Academy course "Claude with Google Cloud's Vertex AI" extends Claude with custom tools, which are capabilities built by the developer for Claude to call.

**Intended result.** Once all the tools are in place, Claude can accept reminder requests written in natural language and turn them into actual scheduled notifications.

**Structure.** The work is divided among three cooperating tools.

| Tool | Responsibility |
|---|---|
| Get the current date time | Gives Claude the current date and the exact time |
| Add duration to date time | Adds a time period to a date |
| Set a reminder | Creates the reminder |

**Why a tool for the current moment.** Reminder requests are often phrased relative to the present. Claude needs to know when "now" actually is before it can interpret them, and the "get the current date time" tool solves that by returning the date together with the exact time.

**Why a tool for date math.** The design avoids depending on Claude to compute dates. A question such as "what date is 379 days from January 13th, 1973" goes to the "add duration to date time" tool, which is reliable and handles the calculation accurately.

**Why a tool for the reminder.** The first two tools only produce information about time. The third is the one that sets up the notification.

**Build order.** The tools are implemented one at a time. The current date and time tool comes first, because the course uses it to show how tool calling works before moving on to the more complex functionality.